**Q: My guess is that the StockPilot weekly-report skill insists on a single script because the inventory files are big. Right?**

Yes, size is the reason it gives. The weekly-report skill from Anthropic's Code with Claude 2026 StockPilot workshop says the CSV files are large and puts `stock_levels` at about 67k rows. On that basis it asks Claude for one script that loads the files once, does all the computation and prints the markdown report. It also names the alternative it rejects: "Don't page through the data with tool calls — that's exactly the pattern this skill replaces."